# HIPAA or FERPA restrictions and OpenTelemetry destinations

A HIPAA or FERPA data-handling restriction with Anthropic limits what an organization's Claude API OpenTelemetry destinations export. A destination is a place that the API delivers traces to. Under the restriction, destinations export only metadata, whichever content mode they are set to, so Full content adds no prompts or responses. They also leave out `user.id`, the `custom_id` of batch requests, and refusal categories. Spans that the Anthropic SDK emits aren't affected.